# When a setting or plugin change fails to save in Claude Code

You change a setting or turn on a plugin, and Claude Code tells you that it didn't work. Check whether Claude Code can write to two files: `~/.claude/settings.json` and the project's `.claude/settings.local.json`. Once both are writable, repeat what you did. A file generated by some other tool has a separate fix, and so does a file whose contents are invalid. The text on screen for this problem reads `a settings change wasn't saved` or `couldn't turn on <plugin>`, in the CLI, the Desktop app and cloud sessions alike.